Code with Claude: Extended San Francisco, dated May 7, 2026, was a second day that Anthropic added to its Code with Claude event. According to Anthropic, demand to attend Code with Claude in person far exceeded its expectations. The company created the extra day, reserved for independent developers and early-stage founders, so that more people could have access to the event experience.